`/sales:pipeline-review` is a Claude command for sales teams, described on Anthropic's Claude for sales page.

```
/sales:pipeline-review
```

It pulls the team's open opportunities and flags three kinds of problem: stalled deals, stage-age outliers, and missing next steps. Anthropic lists it under support for pipeline review and weekly forecasts, next to the `/sales:forecast` command.